To list message batches from Java and page through them, or to do other batch processing work with the Claude API, begin at the messages part of the client. The Anthropic Java SDK nests its batch support there. With an `AnthropicClient` named `client`, call `messages()` and then `batches()`, which gives the full path:

```java
client.messages().batches()
```